**A round stops after someone edits the grader**

Midway through iterating on a Claude app with `/claude-api hillclimb`, the grader file gets modified and the next round never launches. That halt is intended. The grader is among the files listed in `_state.json.harness_paths`, and the runner will not start while a listed file differs from what the user last approved, which keeps the eval from changing unnoticed. Only digested files are watched, so this check is change detection, while the session allowlist for the runner command is the actual boundary. Approval comes from the user running the runner with `--approve-harness`.